**A check that comes before persisting user data**

GDPR and CCPA are data privacy regulations to review before an application lets Claude write user data into files that last beyond the current conversation. The order matters: the review happens first, and the data is persisted afterward. Information that identifies a person, known as PII, is the content that calls for this care. On the Claude API, such files are written through the memory tool, where the developer's own implementation controls storage.